A lesson-plan generator for primary teachers, built on the Claude API, sometimes delivers plans that break off before the final activity. The developer's workaround is to delete those rows from her test results by hand so they don't drag down the average. Now nobody can tell how often it happens.

Deleting hides the problem, and marking the rows wrong blames the model for a length cap. In an eval, every result row that did produce output should carry `stop_reason`, the reason the response ended. When the response hit `max_tokens`, the row also carries `status: truncated`. The clipped plan is then counted and shown in the report, but it is not averaged in as a wrong answer. Because these attempts did produce output, they keep their rows in `results.jsonl`. The `errors.jsonl` sidecar is for attempts that never produced a scorable output.